Visier's listing in the Claude marketplace names four subjects on which the integration gives insights: work performance, employee satisfaction, attrition predictions, and retention of key team members. According to the listing, users get these insights by asking Vee questions about their people and work data in Visier, which requires a Vee subscription.